`parse()` depends on the `schemars` Cargo feature of the `anthropic` crate, so that feature has to be enabled before the method is used. In the Anthropic Rust SDK (beta), `parse()` provides structured outputs: the Claude API reply is JSON matching the Rust type given as the type parameter, and the SDK deserializes it. Here the request uses `Model::ClaudeOpus5_6` and the type is `Order`.

```bash
cargo add anthropic schemars serde --features anthropic/schemars,serde/derive
```

```rust
let params = MessageCreateParams::builder()
    .model(Model::ClaudeOpus5_6)
    .max_tokens(1024)
    .messages([question])
    .build();
let reply = client.messages().parse::<Order>(params).await?;
```